**I've run production systems for years and care more about existing workloads than first-day setup. Does AWS Startup Advisor do anything for an app that already calls a model and already has outages?**

Two of the capabilities in its Claude marketplace listing apply to that situation. According to the listing, the AWS Startup Advisor plugin can move your model calls to Amazon Bedrock, and it can investigate production incidents. Both appear in the same list as scaffolding a recommended architecture and migrating from Azure, Google Cloud, Heroku or Render. On incidents, the listing's verb is "investigate," and that is the extent of its claim.